**One read answers "what was sent?" and "by whom?"**

Two questions start most Safety Case investigations: what the flagged exchange contained, and which sender Anthropic recorded for it. A single message read in the beta Safety Cases API covers both. The exchange appears under `details.content` and the sender under `actor`. You also get the message's ID (`item_id`), its organization and workspace (`organization_id`, `workspace_id`), `user_profile_id`, its creation and expiry times (`created_at`, `content_expires_at`), and a `read_reason`. The object carrying all of this has `type` set to `compliance_review_item`.